`response_format="json"` selects one of the two output formats that the mcp-builder skill's best practices reference, in Anthropic's anthropics/skills repository, asks MCP tools to offer. Every tool that returns data should support both JSON and Markdown. The JSON format is meant for programmatic processing: it delivers machine-readable structured data, includes all available fields and metadata, and keeps field names and types consistent.

```
response_format="json"
```